Memory in Claude Desktop on third-party (3P) is a set of short Markdown files that Claude writes during tasks and reads at the start of subsequent sessions. The files record what Claude has learned about the user: working preferences, project context, and corrections. In Claude Desktop 20.3155.0 or later, Claude also reads and writes them in Chat conversations outside a project, except in Claude for Government. In a scheduled task in the Claude tab outside a project, Claude can read the files but doesn't save to them.